Omar builds React components using Claude Code inside VS Code. In every new session he types a mention to hook Claude up to his browser, and he wishes the connection were already there when the session opens.

With Claude Code v2.1.287 or later, the global config key `claudeInChromeDefaultEnabled` reaches sessions in the VS Code extension as well as the CLI. When it is `true`, extension sessions connect to the browser as they start. When it is `false` or unset, a session connects only after he types `@browser`.

Omar confirms that his version is at least v2.1.287 and puts this in `~/.claude.json`:

```json
{
  "claudeInChromeDefaultEnabled": true
}
```

The same value also turns on Chrome integration for his interactive CLI sessions. Claude Code ignores the key in `settings.json`.